**Two procedures, conflicting advice**

While speeding up a Claude API app with an eval, a developer finds that loop habits point one way and speed-measurement practice another. Should quality stay within noise of baseline, or meet the level the user specified? The user's level governs, and the noise standard matches it only when none was specified. Should timed runs use maximum concurrency? A fixed value is required. Set-aside tasks and the final re-run come from the speed work too. In each disagreement the latency-optimization rules beat the eval hill-climb rules.